Whether setup of Anthropic's `employment-legal` plugin begins, resumes or is skipped depends on four possible states of its config CLAUDE.md. With no placeholders and no pause comment, the plugin counts as configured, and only `--redo` runs setup again. With `[PLACEHOLDER]` markers but no pause comment, the user chooses between starting over and picking up at the placeholders. The comment `<!-- SETUP PAUSED AT: -->` prompts an offer to continue from the marked section, and an absent file launches the interview. This check opens the `cold-start-interview` skill in the claude-for-legal repository.